**Letting one recurring job keep its permission for two weeks**

Mei runs IT for an architecture studio on Claude Desktop on 3P, version 19.56994.0 or later. She has set `mcpPersistentAlwaysAllowEnabled` to `false`, yet a project lead needs a daily job to download drawings from a company connector without watching it.

The daily job is a scheduled task, the connector is a managed MCP server, and the key that fits is `mcpScheduledTaskApprovalLifetimeDays`. If Mei sets it to `14`, the project lead starts a run of the scheduled task and approves the file exchange in that run. The approval covers only that task and lasts 14 days, even with `mcpPersistentAlwaysAllowEnabled` at `false`. Approvals from other sessions don't count.

Any value of `1` or more works this way. It also lets users save approvals in scheduled tasks for other connector tools and for deleting files in a folder.